No payment and no sign-in are required to use one Claude connector that helps military and veteran families locate programs, and looking things up is the only thing it does. Users should not mistake it for the VA or for the military, since it is neither. The connector with these terms is Military and Veteran Family Assistant.